**Our LLM gateway is slow to list models. Can Claude Code wait longer?**

*We route Claude Code through an LLM gateway, and its models endpoint sometimes takes five seconds or so to answer. Is the wait fixed?*

No, it can be extended. The timeout for model discovery, where Claude Code queries the gateway's `/v1/models` endpoint, defaults to 3 seconds, which is shorter than the response time you describe. Claude Code 2.1.269 (September 11, 2026) added the `CLAUDE_CODE_GATEWAY_MODEL_DISCOVERY_TIMEOUT_MS` environment variable to lengthen it. The `_MS` suffix marks milliseconds, so a ten-second timeout looks like this:

```
export CLAUDE_CODE_GATEWAY_MODEL_DISCOVERY_TIMEOUT_MS=10000
```

Confirm with `claude --version` that you are on 2.1.269 or later.